Config changes in Claude for Government do not need to be pushed. Config is the web portal page where tenant administrators and organization owners set product behavior. Claude Desktop checks for changes at launch and while it runs. When a change needs a restart, Claude Desktop asks members to restart.